More than sixty scientific databases, reached through optional connections, and roughly 150 curated skills back the configurable workflow capabilities that come with Anthropic's Claude Science. For a project that crosses domains, planning and routing across them happen automatically. One condition applies: each public database or other third-party resource carries its own license and use terms, and the organization using Claude Science must make sure its use, commercial use included, stays within those terms and its own entitlements.